**Q: I assumed the part after the `@` in a Claude Code plugin ID was always a marketplace name, but my JSON listing has `@inline` and `@synced`. Are those marketplaces?**

They aren't. In `claude plugin list --json`, the `id` suffix depends on how the plugin loads, and only marketplace installs use a marketplace name:

| Kind of plugin | `id` |
| :- | :- |
| Installed from a marketplace | `name@marketplace` |
| Session-only, loaded by `--plugin-dir` or `--plugin-url` | `name@inline` |
| Found in a skills directory | `name@skills-dir` |
| Synced from claude.ai | `name@synced` |
| Built into Claude Code | `name@builtin` |

So `@inline` marks a plugin loaded for that one session, and `@synced` marks one that came from your claude.ai account.